The Fragua Data Spain plugin for Claude, which offers Spanish real estate insights from Fragua by Atlas Real Estate Analytics, includes three components. The first is a connector, also called Fragua Data Spain, that connects to apiv2.atlas-reanalytics.com. The other two are skills: fragua-data-spain-governance, which guides Spanish real-estate analyses, and get-started, which covers how to ask for market data, listings and demographics.